**IT handed me the mail server as one `address:port` string. How does that map onto the self-hosted Claude Managed Agents config?**

Cut it at the colon, because the two halves go into different settings. The part before the colon, a hostname or an IP address, is `mail.host`, which takes no port. The number after the colon is `mail.port`. If the string was `relay.example.com:587`, the settings file would hold:

```yaml
mail:
  host: relay.example.com
  port: 587
  from: cma-server@example.com
  recipients:
    - ops@example.com
```

The `port` line is optional in this case because `587` is the default. Check two things with IT: the port must offer STARTTLS (the server doesn't start with `465`), and the SMTP server's certificate must match the value that you put in `mail.host`.